**`embed()` in the Voyage AI Python library**

`embed()` is the method on the `voyageai` Python client that converts a list of strings into embeddings, the numerical vectors used to measure semantic similarity.

```python
import voyageai

vo = voyageai.Client()

texts = ["Sample text 1", "Sample text 2"]

result = vo.embed(texts, model="voyage-4", input_type="document")
print(result.embeddings[0])
print(result.embeddings[1])
```

The `result.embeddings` attribute is a list with one vector for each input text, so this call yields two. With `voyage-4`, every vector contains 1024 floating-point numbers by default.